Samuel is building a field-service exercise and has written data for only some of the tools he plans to offer. To avoid an error on a trial run, he started creating placeholder files for all the rest.

Those placeholders aren't needed in anthropics/agent-sdk-workshop, the hands-on repo for the Python Claude Agent SDK. A tool category there is a group of pre-built tools backed by static JSON, and every category's data files are optional. When a file is missing, the tools return empty results gracefully instead of crashing.

Samuel can list the categories he wants in `TOOL_CATEGORIES` in his breakout's `config.py`, run the exercise, and add files to its `data/` directory later, matching the shapes in `freeform/data/README.md`. Because an absent file produces empty results and no crash, a tool that comes back with nothing is a reason for him to check whether its data file exists.